An esports league's match-results agent reads one Slack channel and posts scores to it. The access token has an expiry date, and the developer has everything needed to renew it, with the permissions stored as a Java list of two strings.

When a new OAuth credential goes into a Claude Managed Agents vault (the store for MCP server credentials), the Anthropic Java SDK's beta API gathers the renewal settings in `BetaManagedAgentsMcpOAuthRefreshParams`. It takes the `tokenEndpoint`, the `clientId` and the `refreshToken`. The `scope` is a single string with spaces between the permissions, so the list has to be joined first. The client secret is supplied through `clientSecretPostTokenEndpointAuth`.

```java
var refresh = BetaManagedAgentsMcpOAuthRefreshParams.builder()
    .tokenEndpoint("https://slack.com/api/oauth.v2.access")
    .clientId("1234567890.0987654321")
    .scope("channels:read chat:write")
    .refreshToken("xoxe-1-...")
    .clientSecretPostTokenEndpointAuth("abc123...")
    .build();
```

This object is handed to `.refresh(...)` on `BetaManagedAgentsMcpOAuthCreateParams`, the credential's `auth` value.